**Read-write PagerDuty API key in Claude Tag**

A read-write PagerDuty API key lets Claude do more than read: with it, Claude can acknowledge and resolve incidents through the Claude Tag PagerDuty connector. The standard credential for this connector is a general-access read-only key. An admin who chooses a read-write key instead should turn the connector on only in a private incident channel, and not leave it on across every workspace and channel.